A board-game rules helper sends the same long rulebook to the Claude API with every player question, and uses one model for everything from greeting messages to tricky rulings. Its developer's Claude Ultra API credits are gone well before the billing cycle ends.

Monthly cost depends mainly on two things: which model the application uses and how often it runs. Two adjustments fit this app and reduce use of the credits included with Max, Ultra, and Team plans.

First, choose a model that fits each task, deciding separately for greetings and for rulings. Second, use prompt caching for repeated context, which here is the rulebook that accompanies each question. The developer can check model pricing beforehand and follow spend afterward on the Cost page in the Claude Console.